**Q: My test asserts that every response has a thinking block and a final answer. It fails whenever a tool gets called. Bug in the API?**

Both assertions are wrong for that case. On the Claude API, when `claude-opus-5-6` runs with adaptive thinking (`thinking={"type": "adaptive", "display": "summarized"}`) and decides to call a tool, the response ends with the tool call and has no final answer. The answer comes later, once your loop has returned the tool result.

The thinking block is optional too. It comes first when there is one, but the model can skip it when the next step is obvious. A better test for that response checks that it ends with a `tool_use` block and accepts it with or without thinking.